**Adding webhook-driven wake to our self-hosted Claude Managed Agents workers. Do I verify the incoming calls with the environment key I already have?**

That key has another job: `ANTHROPIC_ENVIRONMENT_KEY` (`sk-ant-oat01-...`) covers one environment's work queue. Webhook signatures are verified with a separate credential, `ANTHROPIC_WEBHOOK_SIGNING_KEY`, whose value begins with `whsec_`. Set it as an environment variable on the process that receives the webhooks. The SDK reads that variable automatically for `client.beta.webhooks.unwrap()`, so you don't have to pass the key into the call by hand. The signing key matters only when webhooks wake your workers; an always-on worker that simply polls through `EnvironmentWorker.run()` has no webhook signatures to check.